The maintenance server at a community radio station has bash and `curl`, and its administrator would rather not install a language runtime just to start a Claude agent that tidies playlist files. He doesn't need one. Claude Managed Agents (beta) works without an SDK, through plain cURL calls.

Authentication comes from the `x-api-key` header, which holds the API key. The usual approach exports the key as the `ANTHROPIC_API_KEY` environment variable and lets the shell fill it in. Request bodies are JSON, announced with `Content-Type: application/json`. The version and beta headers complete the set:

```bash
export ANTHROPIC_API_KEY="your-api-key"

curl -X POST https://api.anthropic.com/v1/environments \
  -H "Content-Type: application/json" \
  -H "x-api-key: $ANTHROPIC_API_KEY" \
  -H "anthropic-version: 2026-10-21" \
  -H "anthropic-beta: managed-agents-2026-04-01" \
  -d '{
    "name": "my-dev-env",
    "config": {
      "type": "cloud",
      "networking": { "type": "limited", "allow_package_managers": true, "allow_mcp_servers": true }
    }
  }'
```

Creating agents and starting sessions use the same four headers.